A writing assistant that displays a draft progressively feels quicker to its users than one that shows nothing until the whole draft is done. Building that behavior on the Claude API requires the model to send back its response while the output is still incomplete. The application then handles the output on arrival, updates the screen, and can do other work in parallel. The feature that makes this possible is streaming.